`read -rs TOKEN` captures a new connect token silently at the terminal when you create its Kubernetes Secret for a Claude Enterprise MCP tunnel on Helm, in the case where you store the token yourself. The token is piped to `kubectl`, which prints the new Secret's name.

```bash
(
  printf 'Connect token: '; read -rs TOKEN; echo
  [ -n "$TOKEN" ] && printf %s "$TOKEN" |
    kubectl -n mcp-tunnel create secret generic "tunnel-connect-$(date +%Y%m%d%H%M)" \
      --from-file=connect-token=/dev/stdin
)
```

An install with a name other than `mcp-tunnel` uses that name in the command instead.